**No separate rollback and promote endpoints for plugins**

Release tooling for Claude Enterprise plugins often has a "revert" step and a "ship" step. In the Plugins API both steps make an identical call and differ only in the version ID: older to revert, newer to ship a stored, unserved build. Two limits apply. The plugin must belong to the organization, since a member's own plugin is refused with `403`. Any success also leaves a pin that cannot be lifted through the API or in claude.ai. In Python the call is:

```python
import anthropic

client = anthropic.Anthropic()
client.organization.plugins.update(
    "plugin_01Hq3vX8kZcN2mB7pR4tY9wL",
    served_version_id="pluginver_01Km7tL4pR9xF5sU2zV3jP6q",
)
```